**Review comments on a nightly shell poller**

A pull request added a Bash job that copies Access Transparency events, the Claude Platform record of Anthropic personnel's access to customer content, from the Compliance API Activity Feed. The first draft requested only `anthropic_access` and began each window exactly where the last one ended. The revised loop:

```bash
for TYPE in anthropic_access cmek_preserve; do
  curl --fail-with-body -sS -G \
    "https://api.anthropic.com/v1/compliance/activities" \
    --data-urlencode "activity_types[]=$TYPE" \
    --data-urlencode "created_at.gte=$WINDOW_START" \
    --data-urlencode "created_at.lt=$WINDOW_END" \
    --data-urlencode "limit=50" \
    -H "x-api-key: $ANTHROPIC_COMPLIANCE_ACCESS_KEY" \
    -H "anthropic-version: 2026-10-21"
done
```

**Comment 1: fetch the second type.** When Anthropic preserves content past the standard retention window, the event type is `cmek_preserve`. It is queried at the same endpoint with the same headers, and only the `activity_types[]` value changes.

**Comment 2: drop the planned second parser.** Preservation events have the same fields as access events. One parser is enough, provided it stores `type`, since `accessed_at` means the preservation time on a `cmek_preserve` event.

**Comment 3: move `WINDOW_START` back.** Back-to-back windows assume the feed's usual 1-minute indexing lag, which these two types do not follow. An event can become visible up to 2 business days after its `created_at`. Set `WINDOW_START` at least 2 business days before the previous `WINDOW_END`, and use the unique `id` to discard repeats.

**Comment 4: label the timestamps correctly.** The draft's report showed `created_at` under "time viewed". That field is when Anthropic recorded the event, and visibility usually follows shortly. The view itself happened at `accessed_at`, which can precede visibility in the feed by up to 2 business days.

**Comment 5:** check `has_more` in the response, because the request limits each page to 50.